**Q: I downloaded Anthropic's ZDR eligibility CSV. How can I tell I got the whole file and not a damaged copy?**

Compare it with the metadata that the Claude API returns when you list versions of the zero data retention (ZDR) eligibility list (beta `platform-efs-attestation-2026-11-05`). Every version carries `type`, `id`, `policy`, `created_at`, and a `file` object holding `size_bytes` and `sha256`:

```json
{
  "type": "eligibility_list",
  "id": "elst_011CZkZEw1jJdr7oATSiWoB2",
  "policy": "efs_edc_20261119",
  "file": {
    "size_bytes": 8012345,
    "sha256": "9f86d081884c7d659a2feaa0c55ad015a3bf4f1b2b0b822cd15d6c15b0f00a08"
  },
  "created_at": "2026-12-01T17:00:00Z"
}
```

Before matching any end customers, measure the downloaded file's size and compute its SHA-256 hash. Both must equal those two fields. A mismatch in either one means you download the entire file again.